A new vendor, a strategic partner and a commodity supplier call for different tone and approach when contract edits are proposed. Edits also differ in weight, so must-haves should be separated from nice-to-haves. Negotiable items rated YELLOW should have a fallback ready if the first ask fails, and every edit should come with a short professional explanation fit for opposing counsel. These four practices are among the redline guidelines in the `/review-contract` skill of the Legal plugin in Anthropic's knowledge-work-plugins repository.